Knowledge-synthesis, a skill in Anthropic's enterprise-search plugin, gives Claude attribution rules for citing search results. Claude should always name the source type and include the specific location (channel, folder, thread) and the date or relative time. It adds the author when relevant and document or thread titles when available. Three rules depend on the tool placeholder: ~~chat citations note the channel name, ~~email citations note the subject line and sender, and ~~cloud storage citations note the document title.